**Sending coding tasks from a phone to the desktop**

Marisol, a freelance web developer, remembers typing a task on her phone during her commute and having a Claude Code session start in the Desktop app on her computer. She wants to set this up again on a new laptop.

The feature she remembers is Dispatch. It started Claude Code sessions in the Desktop app from tasks sent from a phone. Dispatch is retired, so she should not plan her routine around it.

Claude Code has other ways to involve a phone. The Claude mobile app can start a cloud session, which runs on cloud infrastructure instead of her machine and keeps running after she closes her laptop. To reach a local session, meaning one in her terminal, her IDE, or the Desktop app with **Local** selected, from another device, she uses Remote Control.